A gym-membership kiosk written in C# answers visitors' questions through the Claude API. Its developer wants throttling handled one way, other client-side mistakes logged together, and server trouble shown as "back shortly". So far he parses status numbers by hand.

The Anthropic C# SDK gives each case a class. For 4xx statuses there are `AnthropicBadRequestException` (400), `AnthropicUnauthorizedException` (401), `AnthropicForbiddenException` (403), `AnthropicNotFoundException` (404), `AnthropicUnprocessableEntityException` (422) and `AnthropicRateLimitException` (429). All 4xx exceptions also inherit from `Anthropic4xxException`. Statuses of 500 and above raise `Anthropic5xxException`, network failures raise `AnthropicIOException`, and the base class is `AnthropicApiException`.

```csharp
catch (AnthropicRateLimitException) { /* 429 */ }
catch (Anthropic4xxException) { /* other 4xx */ }
catch (Anthropic5xxException) { /* 500 and above */ }
catch (AnthropicIOException) { /* network */ }
```

Since 429 is a 4xx status, its clause comes before `Anthropic4xxException`.